Admins governing Claude in an organization may want to customize how data is retained, get access to audit logs, or understand how projects are seen and shared. The Help Center answers each of these needs with a dedicated article. Claude Academy points admins to them under the titles "Custom data retention controls," "Access audit logs," and "Project visibility and sharing."